If your printed counts differ from the ranges Anthropic reports for its effort comparison, check the prompt and the model, since the numbers depend on both. The sample Python program requests `claude-opus-5-6`, whereas the published low-to-high ranges were collected on another version. They come from three runs of the effort sweep on Claude Opus 5.5. In that sweep the same prompt goes to the Claude API at each level of effort, the setting that determines how many tokens Claude spends responding.